**The log mentions a Secret, but this host runs Docker Compose**

On a Docker Compose host, a setup error for a Claude Enterprise MCP tunnel may refer to settings that you never wrote under those names. A reference to a key of the `mcp-tunnel` Secret points to a file in `data/`. `TUNNEL_ID` in `.env` is reported as `tunnel.id`, and `TUNNEL_DOMAIN` as `tunnel.domain`. The reason is that the setup component's log uses the Helm chart's names.